**The User profiles page in linked billing**

The User profiles page in the Claude Console is where a platform using Anthropic's linked billing (beta) checks usage for an individual customer. Selecting a customer on the page displays that customer's usage. The spend figure shown for the platform is narrower than total usage: it counts only what the platform itself paid on the customer's behalf. Linked billing lets the platform choose on each request whether the customer or the platform pays, so customer-paid requests add nothing to the platform's spend there.